**Worked example: a candidate list for black oxide**

The `supplier-quote-request` skill in the Claude for Manufacturing plugin illustrates its step 8 candidate list with a black oxide finishing job. The first task is to find the commodity row in the plant's `### Approved suppliers` table and give the reason for the match, in words such as *"black oxide, matched on the drawing note 'black oxide per MIL-DTL-13924'"*. Had two rows been plausible, the skill would direct Claude to ask the buyer and not pick.

The list has five columns:

| Supplier | ID | Approval status | Basis | Requalification |
|---|---|---|---|---|
| Example Finishing | VEND-5120 | approved, single source | Plant context, Black oxide row, marked single source | none |
| Example Plating | VEND-5133 | not confirmed approved | NetSuite vendor, category finishing; not on the approved table | first article and a process audit before production |
| Example Metalworks | VEND-5141 | not confirmed approved | Same | Same |

Two of the three suppliers appear in NetSuite but not on the approved table. They get the status *not confirmed approved*, since ERP records show that a vendor exists, not what it is approved for. In the reverse case, an approved ID missing from the vendor records, the status reads *approved in Plant context, not found in vendor records*.

Example Finishing's row is marked single source. A commodity also counts as single source when it has exactly one approved supplier, so Claude is told to count in code from the table rather than read the note alone, and to flag the result loudly and first.

Each count on the list (approved, not confirmed approved, single-source commodities) goes into the figures block along with the table and filter that produced it.